A game studio's build bot runs a Managed Agents session that fixes failing level scripts. After a network blip the Rust bot reopens its stream and waits, but it never sees the tool call that the agent made while the connection was down.

Reopening alone can't recover that call, because a newly opened stream on a Managed Agents session delivers only later events. Earlier ones are in the session's event history, which the Rust SDK reads through its beta methods:

```rust
let events = client.beta().sessions().events();
let history = events.list(&session.id).auto_pager();
```

After a disconnect, the bot should open the stream again with `events.stream(&session.id)`, then go through the history from `auto_pager()`. The history also includes events that the bot dealt with before the blip, so it needs to keep the handled event IDs and skip them.